**Scheduled runs in Claude Managed Agents**

Claude Managed Agents supports scheduled runs. Carl Johnson, a sales development leader at Anthropic, listed this among the reasons that his team chose the platform for its buying agent, under the heading of flexibility to support more use cases. As of his September 30, 2026 article, customers discovered the agent on Anthropic's website, and Johnson said that scheduled runs give the team a path to explore other types of customer engagement.